# Decision guide: which Claude Code sessions do managed settings block in a HIPAA-ready organization?

Claude Enterprise organizations that use the HIPAA configuration can deploy four recommended managed settings keys: `forceLoginMethod`, `forceLoginOrgUUID`, `allowedProviders`, and `cleanupPeriodDays`. Some sessions can still run without the configuration after that. Match each situation to its action.

**Developers have `ANTHROPIC_API_KEY`, `ANTHROPIC_AUTH_TOKEN`, or `apiKeyHelper` set.** Either `forceLoginMethod` or `forceLoginOrgUUID` is enough for Claude Code to refuse sessions that authenticate this way. Setting `forceLoginMethod` to `"claudeai"` also points developers at claude.ai sign-in instead of Claude Console.

**Developers hold Claude Console sign-ins or federation credentials.** Don't assume the four keys stop them. These are among the sessions that can still run without the HIPAA configuration, so review what Claude Code checks for each sign-in path and credential.

**The organization also uses server-managed settings.** Have an Owner add the same keys there.

**Computers run v2.1.163 through v2.1.284.** These versions ignore `allowedProviders`, the key that blocks cloud providers and gateways, so they can still start on either. Add `requiredMinimumVersion` with the value `"2.1.285"` to the same managed settings, and they refuse to start.

**Computers run a version before v2.1.163.** Neither `requiredMinimumVersion` nor `allowedProviders` has any effect on them. Update those computers. Running `claude --version` shows what is installed.

**Developers use the Code tab of Claude Desktop.** Put `forceLoginOrgUUID` in the Claude Desktop policy too. Otherwise, someone who already uses a Claude API key or Claude Console account in Claude Desktop can keep running Code tab sessions with it, even though Claude Code's managed settings contain the key.